Whenever a timetable edit fails, a school's scheduling assistant replies to Claude with the same two words: "edit failed". Sometimes "Room 12" occurs three times in the file, and sometimes the quoted line isn't there at all.

Those are the two matching failures of `str_replace`, the exact-text replacement command in Claude's text editor tool (`str_replace_based_edit_tool`). The application reports each in a `tool_result` block with `"is_error": true` and a message that fits the case. Several matches can be reported like this:

```json
{
  "type": "tool_result",
  "tool_use_id": "toolu_01A09q90qw90lq917835lq9",
  "content": "Error: Found 3 matches for replacement text. Please provide more context to make a unique match.",
  "is_error": true
}
```

When nothing matches, the block keeps the same shape and the content becomes "Error: No match found for replacement. Please check your text and try again." The first message asks for more surrounding text, while the second points to a mistake in the text itself.